A golf equipment store's first back-office bot wrote straight to the live catalog. One misread request changed a dozen product descriptions before anyone saw them.

The merchant agent in Claude for commerce, an open-source blueprint for commerce agents on Claude, does not apply writes directly. Whatever it proposes, be it a listing update, a price change, an inventory action, a promotion, or a campaign, becomes a staged change: a pending write with a server-generated ID. The operator sees it as a preview card.

Nothing takes effect until a person approves the change outside the conversation. That means a merchant portal button on the Messages API path, a console confirmation prompt on the Agent SDK path, or an always-ask permission policy on the apply tool on Claude Managed Agents. Typing approval into the chat approves nothing.